# How to update field handling when leaving `skills-2025-10-02`

The Claude API's Skills API, which creates and manages Agent Skills, is out of beta and works with no beta header. Integrations that still send `anthropic-beta: skills-2025-10-02` are not forced to change: their requests keep working and keep returning the beta response shapes. Dropping the header switches responses to the current shapes, so update the code that reads them at the same time.

1. **Rename the label field.** Replace `display_title` with `display_name`. The beta field allowed up to 64 characters and had to be unique per workspace. The current one allows up to 255 characters, is not unique, and is derived from the `name` in `SKILL.md` when you omit it.

2. **Rename the newest-version pointer.** `latest_version` held an epoch-microsecond string, for example `"1759178010641129"`. Its replacement, `latest_version_id`, holds a version ID such as `"skver_01AbCdEfGhIjKlMnOpQrStUv"`. One call to `GET /v1/skills/{skill_id}/versions/latest` resolves the newest version.

3. **Read `source.type`.** Under the beta, `source` was the string `"custom"` or `"anthropic"`. It is now an object like `{"type": "custom"}`, and the example catalog value is `"anthropic_example"`.

4. **Stop reading `directory`.** Version objects no longer include it. The field always equaled the Skill's `name`, so use the name instead.

5. **Update type references.** The beta defined one response type per operation, including `CreateSkillResponse` and `GetSkillResponse`. The current API uses four types: `Skill`, `SkillVersion`, `DeletedSkill` and `DeletedSkillVersion`.